Testing on copies is the recommended way to try a new workflow in Claude Cowork. The first run operates on duplicated data, and the live folder comes into play only once the user has seen the workflow behave. Take a scheduled task built to run every Friday: its initial run should go against a copy of the data, and after the user has watched it work as intended, they point it at the live folder.